Beyond expenses, approvals and cards, one Claude marketplace plugin for company spend names tools in several other areas. Five are `budgets`, `get_fund_account`, `get_fx_rate`, `get_invoice_inbox` and `get_merchant`. Two carry "payql" in their names, `execute_payql_query_async` and `get_payql_catalog`, and two refer to playbooks, `draft_playbook` and `get_playbook`. The remaining three are `dispatch_widget_action`, `get_job_status` and `get_agent_job_status`. The plugin that lists these tools is Payhawk for Claude.